`cma-server reseal` is the command to run after upgrading self-hosted Claude Managed Agents from 0.14.0 or earlier if the old deployment had no encryption key. Until you run it, stored credentials don't work.

```bash
cma-server reseal
```

The key itself comes first, because releases after 0.14.0 need one before the server can start. Supply it in `CMA_STORE__CREDENTIALS_ENCRYPTION_KEY`, which is one of the database settings.